A `GET` request for `/v1/agents` on the host `api.anthropic.com` is what the Claude API receives when the `ant` CLI lists agents, which are in beta. A developer can see this mapping from command to endpoint by turning on the CLI's HTTP trace. The lines `GET /v1/agents HTTP/1.1` and `Host: api.anthropic.com` appear on stderr after running this command:

```bash
ant --debug beta:agents list
```